An innovation lead at a law firm has several ways to give lawyers access to the same AI assistant and must decide which to switch on first. According to Anthropic's adoption roadmap in "Claude for the legal industry", Claude's product surfaces come online in a specific order in most pilots. Skills and plugins come first because they are low-risk and high-reuse. The Microsoft 365 add-ins follow, extending what the pilot team has built into Word, Excel, PowerPoint and Outlook. Claude Cowork, the desktop application, tends to arrive at the back end of the pilot. The cue for it is readiness to move from single-document work to matter-level work that spans files and apps.